**What's actually inside the Video to Text plugin?**

Pagespool's Video to Text plugin in the Claude marketplace includes two components. The first is called "Pagespool for Video Transcription", and it connects to `api.pagespool.com`. The second is named `video-to-text`, and its description covers the transcription task: turning a video into text, either as a clean transcript with times and speakers or as subtitles (SRT). Anyone reviewing the plugin before adding it to Claude can therefore see which address the first component connects to, and which component describes the transcription work.